A developer building a travel-planning assistant notices that replies start more slowly as an itinerary chat grows. Her code uploads the whole history every turn, and she has begun writing logic to trim requests by hand.

Message threads, a beta feature of the Claude Messages API, address this. A thread keeps the conversation on the server for a short time, so later requests carry only new messages, and time to first token stays lower and steadier. The SDK thread helper handles the bookkeeping. It adds the `message-threads-2026-08-12` beta header to every request that uses the thread, so she never sets it herself. On the first turn it creates the thread. On later turns it continues the thread, sending just the new messages and omitting `system` and `tools`, because the thread retains the values from the create request.